*With output capped at 16 tokens, the preserved-thinking probe is basically free, right? I was going to point it at our whole archive.*

It isn't free. `drop_block_probe.py` replays captured conversations against the Claude API's `/v1/messages` endpoint to see whether thinking blocks get dropped on models like Claude Mythos 5.2, and every request is billed. The small `max_tokens` cap limits output only, while each request still carries its conversation history as input.

Estimate the spend as the number of requests times their input size at current rates. Look those rates up instead of quoting remembered ones, and get the whole measurement budget approved before the first run. For that first run, use `--max-requests` and `--max-conversations` to limit how much is sent.